**Moving a memory-enabled session from a cloud environment to your own sandbox**

Switching a Claude Managed Agents session from a cloud environment to a self-hosted one requires no change in how you give it memory. The ceiling stays at 8 memory stores per session, and you still declare them when you create the session. In this beta feature, the field that carries the list is `resources`, written `Resources` if you work in Go or C#.